A human resources partner was rewriting job descriptions for a help desk and got stuck on one point: if software answers most everyday questions, what will the people be there to do? Intercom, the customer service platform behind the Claude-powered AI agent Fin, offered its outlook in Anthropic's customer case study on the company. Looking ahead, Intercom envisioned support teams becoming strategic operators. The role has two parts: enhancing the AI systems, and focusing on the most complex customer needs. This was presented as Intercom's vision for the future, part of its effort to reimagine the partnership between AI and human support teams with Claude. It built on something Intercom said it had already seen, namely support teams turning to strategic work instead of repetitive tasks once Fin handled routine inquiries.